**Reading a finished subagent's text and totals**

When a subagent finishes, a TypeScript Agent SDK app can read its text from `content` (text blocks with optional `citations`), its identity from `agentId`, its `prompt`, and the figures in `totalToolUseCount`, `totalDurationMs`, `totalTokens` and `usage`. Other details may be missing, since `agentType`, `resolvedModel`, `modelsUsed`, `toolsUsed`, `toolStats`, `worktreePath` and `worktreeBranch` are all marked optional. This shape is the member of the `Agent` tool's `AgentOutput` union whose `status` is `"completed"`.

```typescript
// out: AgentOutput
if (out.status === "completed") {
  const text = out.content.map((block) => block.text).join("\n");
  console.log(text, out.totalDurationMs);
}
```